New to a dog-training advice app that runs on Claude Haiku 5.5, a developer is told never to touch earlier turns, but nobody can say why or what to do when a turn needs correcting.

The reason is preserved thinking: on Claude Haiku 5.5, Claude Fable 5.1 and the other models that have it, the Claude API accepts a replayed `thinking` block as valid only if the conversation before it matches the block's `signature`.

The published explanation sits under another model's name. It is Breaking change 3 in the guide to migrating to Claude Fable 5.1 from Claude Fable 5. That entry gives the three-step check and the append-only form of each edit, which answers both of the developer's questions. Anyone new to the check should read it first, before running `/claude-api preserved-thinking-migration` on the app's harness.